A fantasy game studio uses Claude for character dialogue. Its error handler assumes that any rejected retry carrying a credit token is a malformed request and files a bug. One evening it logs a response with an unexpected status:

```text
fallback_credit_token: redemption temporarily unavailable
```

The token belongs to fallback credit, a beta feature (header `fallback-credit-2026-07-01`) that lets a refused request go to another model without paying to cache the conversation twice. All token errors begin with `fallback_credit_token:`, but they don't all share a status. This one is a 529 `overloaded_error`, while the others are 400 `invalid_request_error` responses.

The 529 means that the token can't be checked at the moment. The studio's handler should therefore look at the status as well as the prefix, and treat this case as temporary: the same request with the same token can be sent again within the token's 5 minutes.